**Questions and answers: variants and availability of Claude's tool search tool**

*What is the feature?*
The tool search tool lets Claude look through a catalog of tool definitions and load the ones that a request needs.

*Is there more than one kind?*
There are two variants, and they differ in how Claude phrases its search. With `tool_search_tool_regex_20251119`, Claude builds regex patterns. With `tool_search_tool_bm25_20251119`, Claude writes queries in natural language.

*Does BM25 need a different model than regex?*
No. Claude 4.5 and later models support both variants.

*Is it a beta feature?*
No. Its status is stable on all of these platforms:

- Claude API
- Amazon Bedrock
- Claude Platform on AWS
- Claude Models on Google Cloud, in both the Anthropic managed and the Google managed forms
- Microsoft Foundry

*My code calls Amazon Bedrock's bedrock-runtime through the Converse API. Can it use tool search?*
Not through Converse. On bedrock-runtime, the tool search tool is offered through the InvokeModel API only, so those requests need to go through InvokeModel.

*Do I have to write the search logic?*
No. Both built-in variants run as a server-side tool, so the API performs the search.

*Can I write it anyway?*
Yes. A developer can implement a custom tool search on the client side in place of the server-side tool.

*How do I declare the BM25 variant?*
Add this entry to the request's `tools` list:

```json
{
  "type": "tool_search_tool_bm25_20251119",
  "name": "tool_search_tool_bm25"
}
```